# Design note: recording policy attestations on a new user profile

A Claude API user profile is a record of a customer that a platform serves, created with the beta endpoint `POST /v1/user_profiles`. The optional `policy_attestations` parameter records attestations on the profile at creation. It is a map: each key is an attestation key, and each value says how the platform established that attestation.

**Preconditions.** Only platforms that Anthropic has approved for this can send the parameter, and the request needs the `platform-efs-attestation-2026-11-05` beta header.

**Keys.** A platform cannot make up its own. A key must be one that Anthropic has published, for example `efs_edc_20261119`, and any other key is rejected. Sending a key with `null` as its value records nothing.

**Values.** There are two types.

With `list`, the platform states that it found the end customer in a version of the attestation key's eligibility list. The `eligibility_list_id` field names that version and is prefixed `elst_`.

```json
{
  "policy_attestations": {
    "efs_edc_20261119": {
      "type": "list",
      "eligibility_list_id": "elst_..."
    }
  }
}
```

With `policy`, the platform states that it applied the definition in the attestation key's policy by itself.

```json
{
  "policy_attestations": {
    "efs_edc_20261119": { "type": "policy" }
  }
}
```

**Choosing a type.** The `policy` type is open only to platforms that Anthropic has approved to apply the definition themselves. A platform without that approval uses `list`.

**After creation.** The call returns a `BetaUserProfile` with an `id` prefixed `uprof_`. Sending that `id` in the `anthropic-user-profile-id` header of a Messages, Message Batches or token counting request attributes the request to the customer.